Keeping a record of each started job and its stored result gives an application something to return if Claude asks for the same work a second time. It hands back the running job or the saved outcome, and nothing new starts. The second request is rare, but it happens on the Claude Messages API when Claude calls a tool again and leaves the late result of an earlier `status: "running"` call unused. For async tools whose second run would cost money or change something, this is what making a repeat call safe means.